**I listed my Message Batches and only got 20 back, but I'm sure I have more than that. Is 20 some kind of hard cap?**

No, 20 is only the default page size. The List Message Batches endpoint of the Claude API (`GET /v1/messages/batches`, documented in the beta API reference) has an optional `limit` query parameter that controls how many items come back per page. When you omit it, the value is `20`. You can set it to any number from `1` up to `1000`:

```bash
curl "https://api.anthropic.com/v1/messages/batches?limit=100" \
    -H 'anthropic-version: 2026-10-21' \
    -H "Authorization: Bearer $ANTHROPIC_API_KEY"
```

That request asks for up to 100 batches on one page. The real ceiling is `1000` per page, so a Workspace with more batches than that has to be read across several pages.